Priya keeps the books for a small bakery. She has seen too many meetings derailed by two documents showing two different cash balances, and she asks whether the short business overview attached to the owner's weekly report is calculated separately from the overview's own skill.

In Anthropic's Small Business plugin, the report-pack skill tells Claude not to recompute those numbers. The overview is called the pulse, and it covers cash, sales trend, pipeline, a watch list and the one thing needing attention. The `business-pulse` skill owns those numbers. After the report pack runs, report-pack has Claude invoke `business-pulse` for the same period and use what comes back. The stated reason is that leaving the calculation with `business-pulse` keeps one set of figures. Report-pack treats the pulse as context for the pack, shown in two or three lines, and not as a second report.